**Questions and answers about the endpoint URL for Claude Models on Google Cloud (Anthropic managed)**

*Should an SDK program hardcode the endpoint?* No. On this platform, which is the Anthropic-operated Claude API reached through a Google Cloud project, the beta SDK clients assemble the URL themselves. They use three inputs: the project ID, the workspace ID and the location. Typing the address into SDK code is the wrong approach; supply the three values and let the client do the rest.

*Which region should the location be set to?* None. `ANTHROPIC_GOOGLE_CLOUD_LOCATION` falls back to `global` when unset, and `global` is the value to keep.

*What about a program that uses no SDK?* A raw HTTP caller takes the URL from Anthropic's documentation page for this platform. It authenticates with a Google access token in the header `Authorization: Bearer <Google access token>`.

*Does the raw request also carry an API key or a workspace header?* It carries neither. Leave out `x-api-key`, and leave out `anthropic-workspace-id`. The workspace ID already sits inside the URL, so the header has no place on these requests.

*How does a TypeScript program choose a project different from the one in its environment?* It passes the value to the constructor, which takes priority over environment variables. TypeScript spells the options `project` and `workspaceId`:

```typescript
import { AnthropicGoogleCloud } from "@anthropic-ai/google-cloud-sdk";

const client = new AnthropicGoogleCloud({
  project: "my-project",
  workspaceId: "wrkspc_...",
});
```

PHP uses the same two names. Python and Ruby write `project` and `workspace_id`, and Go writes `Project` and `WorkspaceID`.